**Q: Multiples go to one decimal in Anthropic's pitch-deck skill, so 9.69 shows as 9.7x, right? What does it do with growth rates and share?**

Right, one decimal is the typical convention for multiples in the pitch-deck skill from Anthropic's financial-services repository, and 9.69 → 9.7x is its own example. CAGR (compound annual growth rate) rounds to a whole percent or to 0.5%, so 16.4% appears as 16% or 16.5%. Market share rounds to the nearest 5% or matches the source data, with 21.4% shown as 20%. These conventions can be adjusted for magnitude and template style. The governing principle is that rounding should not materially change the figure, which means smaller values call for finer precision.